**How the Managed Agents SDK surface groups into families**

Seven top-level resources and eight nested ones cover what a program can manage in Claude Managed Agents (beta). In Python spelling they group as follows:

```
agents         -> versions
environments   -> work (self-hosted)
sessions       -> events, threads, resources
deployments
deployment_runs
vaults         -> credentials
memory_stores  -> memories, memory_versions
```

A nested resource is reached through its parent, as in `sessions.threads` or `vaults.credentials`. All of these paths hang from one namespace, `beta`, written `client.beta` in Python and TypeScript and `client.Beta` in Go.